**Polish items in a deck check**

Inconsistent fonts or colors, dates written in varying formats, spacing or alignment problems and orphaned text are treated as polish items when Anthropic's Pitch Agent plugin checks a presentation. They rank below the issues that must be fixed before client delivery (Critical) and those that should be fixed (Important). The ib-check-deck skill in the anthropics/financial-services GitHub repository gives these four items the severity name Minor.